**Aren't Claude projects locked to their creator unless an admin enables sharing?**

It's the other way round. On both Claude Team and Enterprise plans, project sharing and public projects are allowed by default. That means any staff member can make a project visible to everyone in the organization without an Owner changing anything first. For most organizations the default is fine. Anthropic's guidance for nonprofits makes one exception: if your teams handle confidential casework, turn Public projects off. An Owner does this under Organization settings > Data and privacy, the page that controls whether projects can be shared and made public.